`pulse_compute.py`, the morning-plant-pulse engine in the Claude for Manufacturing plugin, prints a short summary when it runs. If a subtotal does not reconcile, it exits with code 2 and lists the checks that failed. After an exit 2, nothing the engine wrote is used, with one exception: the `safety:` lines it printed. The `--safety-only` flag takes the place of `--out`, prints those `safety:` lines and writes nothing. The `daily-production-report` skill runs the engine in that mode.

```
python3 -I ../scripts/pulse_compute.py --exports exports --safety-only
```